A tech lead at a recruiting firm is drawing up a checklist for a bot that sits in Zoom interviews. He needs to know which credentials are mandatory and whether any are on their way out.

The bot authentication reference in the Zoom plugin (`partner-built/zoom-plugin` in Anthropic's knowledge-work-plugins repository) lists three token types for Zoom's Meeting SDK and marks none of them as deprecated:

- The JWT signature initializes and authenticates the Meeting SDK. It is always required.
- The ZAK token (Zoom Access Key) authenticates as a Zoom user. It is situational.
- The OBF token (On-Behalf-Of) joins external meetings with user attribution. It is not always required, but its entry reads "No (required Feb 2026)".

His checklist therefore puts the JWT signature on every join and treats the other two according to the meeting.